`ccr_session_deleted` is an activity type that does not always meet the usual availability window of the Compliance API Activity Feed, Anthropic's record of organization activity. Activities in general can be queried within 1 minute of occurring, but some entries of this type take longer. Security posture activities form the second exception and can also need more than a minute before a query returns them.